`phone_voicemail:read` is the Zoom classic OAuth scope for viewing your call voicemail information. The Zoom plugin's `classic-scopes.md`, in Anthropic's knowledge-work-plugins repository, associates it with four APIs: Get voicemail details, Get user voicemail details from a call log, Get user's voicemails, and Download a phone voicemail. Its admin form, `phone_voicemail:read:admin`, views all users' call voicemail information and lists those same four with one addition, Get account voicemails.